Before creating an encryption key for a workspace on Claude Platform on AWS, find out two things: which region the workspace is in, and which AWS account hosts your organization. Those answers decide where the key goes. The key is an AWS KMS key, and the feature that uses it is CMEK, short for customer-managed encryption keys. CMEK setup calls for the key to share the workspace's region and to belong to the organization's hosting account.